"Modern, premium, kind of industrial" is the whole design request that a bicycle-lock company gave its developer. Adjectives alone leave Claude Opus 4.8 little to follow, whereas it follows explicit specs precisely. Anthropic's example brief for a supplement brand's landing page shows the level of detail to aim for. These lines are excerpts from it:

```text
Use 4px corner radius consistently across cards, buttons, inputs, and media frames.

Buttons should be flat and precise, with subtle hover changes using transition: all 160ms ease out where brightness and border contrast shift slightly rather than using dramatic motion.

Color palette should stay within this range:
#E9ECEC, #C9D2D4, #8C9A9E, #44545B, #11171B.
```

The same brief names Alumni Sans SC as the font for sub texts. It also fixes the page order: a hero, a benefit grid, a formulation or ingredients section, and finally a CTA (call to action). The lock company's developer should collect equivalent values for this brand (hex codes, radius, font, hover timing, section order) and state each one in the prompt.